`mcp-tunnel-3` is the name given to the new install when replacing a Claude Enterprise MCP tunnel marked "This is a beta tunnel". It takes the place of `mcp-tunnel` in each step and command for the new install only, and that install's files live in their own directory. Setup runs next to the old install, with Helm or Docker Compose, through the test tool call. A removal command that names `mcp-tunnel-3` or runs in its directory hits the new install, so removal uses the old install's name, `mcp-tunnel` by default.